`scopes_supported`, in an MCP server's Protected Resource Metadata document, is intended to represent the minimal set of scopes necessary for basic functionality. That is its role in Model Context Protocol (MCP) authorization for HTTP-based transports, version 2026-07-28. Scopes beyond that minimum are meant to be requested incrementally through the step-up authorization flow, in which the client re-authorizes after the server challenges it for more scopes.